**What is the Campaign Monitor plugin for Claude, and what would I use it for?**

Campaign Monitor is a marketing platform for creating, sending and measuring campaigns, and it has a plugin listed in the Claude marketplace. The listing sums it up as "Report, audit, and draft campaigns in plain language." After you connect your Campaign Monitor account to Claude, you can do three kinds of work by asking in ordinary words: check how your campaigns performed, understand your audience, and draft your next campaign. A typical request would be to summarise recent campaigns or to draft an email for inactive subscribers.